On his first day, Can Wang is handed an MCP server registered under the name `my-server` and told to "get a feel for it." He wants to see which servers are available, try a tool, read a file it exposes, and leave nothing running afterwards.

The experimental `mcpdo` client, from `@modelcontextprotocol/inspector`, covers this over one open connection:

```bash
mcpdo servers/list                            # entries available to connect
mcpdo connect my-server                       # open the connection
mcpdo @my-server tools/list
mcpdo @my-server tools/call echo message:=hi
mcpdo @my-server resources/read file:///tmp/notes.txt
mcpdo connections/list                        # currently open
mcpdo disconnect my-server
```

He first lists the catalog entries, then connects one. The `@my-server` prefix sends each later command to that connection: listing tools, calling `echo` with `hi`, and reading the notes file. Finally he checks what is open and disconnects.